# Finding a day's artifact creation by MIME type in the Claude API

To see artifact-creation activity for one particular day, split according to MIME type (the identifier for the format of a piece of content), a caller uses the Claude API's organization analytics API. The request to send is this one:

```
GET /v1/organizations/analytics/artifacts
```

Anthropic names this operation Get Artifact Activity and documents it as a beta endpoint. The reference describes its job in one line: "Get artifact-creation activity for a given day, broken out by MIME type."